`discord-announcement-writing` is one of the 15 instruction-only skills in Discord Messages Skills by Automations.app, a plugin in the Claude marketplace. It writes Discord community announcements, release notes, product updates and important notices. The skill builds this text using three things: verified availability, impact and reader instructions. Like the rest of the plugin, it has no account connection and does not send what it writes.